**Found what looks like a security problem in anthropics/claude-cookbooks. I assume I email someone about it and skip the public issue tracker?**

Yes. The Claude Cookbooks contributing guide says to report security issues privately, and the address it gives is security@anthropic.com. The guide points to GitHub Issues and the Anthropic Discord for getting help, but its instruction for security issues is the private report by email. That instruction sits beside two other security rules for contributors to the repository: never commit API keys or secrets, and use environment variables for sensitive data.